Rewriting a file and giving it a new location can be done in one request on a Claude Managed Agents memory store, the public-beta collection of text files that carries over between sessions. The request identifies the existing memory by its `mem_...` ID, so the `path` it sends is the new value and not a lookup key. Either field may also be changed alone. The Python SDK method that does this is `client.beta.memory_stores.memories.update`:

```python
client.beta.memory_stores.memories.update(
    mem.id,
    memory_store_id=store.id,
    path="/preferences/indentation.md",
    content="Always use 2-space indentation.",
)
```